**When is it actually worth using subagents in Claude Code?**

Use them for work that can run in parallel. Subagents take on separate pieces of a job at the same time, and the main Claude Code session aggregates their results.

Three kinds of task fit well:

- Searching different parts of the codebase at once.
- Reviewing a diff along separate dimensions.
- Generating competing implementations simultaneously.

In each case the work splits into parts that can proceed side by side. If you wanted several alternative versions of a feature to compare, for example, subagents could produce them at the same time, and the main session would collect what they return.